Two mistakes are possible when choosing exemptions for a privacy request, and only one can be undone. An attorney reviewing a draft can strike a plausible exemption that was over-asserted. Dropping one that later turns out to apply is costly, because disclosure effectively destroys it. For this reason Claude is instructed to put forward every exemption with a good-faith basis, mark those in doubt and leave the trimming to the attorney. The `dsar-response` skill for Data Subject Access Requests, in Anthropic's privacy-legal plugin, sums this up as preferring "the recoverable error."